`/commercial-legal:renewal-tracker` is the command that runs the renewal-tracker skill from the commercial-legal plugin in Anthropic's claude-for-legal repository. It takes two optional arguments. `--days N` changes the window of upcoming deadlines that the report covers, and `--missed` switches to Mode 4, which lists cancel-by deadlines that passed without a recorded cancellation.

```
/commercial-legal:renewal-tracker
```

```
/commercial-legal:renewal-tracker --days 180
```

```
/commercial-legal:renewal-tracker --missed
```